# Design note: where Claude's deletion prompt applies

In the unified Claude experience, which combines chat and Claude Cowork in one conversation, Claude can act on your computer in more than one way. A safeguard against permanent deletion covers one of those ways and leaves out others.

## Two routes to a local machine

The first route is a connected folder. In Claude Desktop, you give Claude access to a folder on your computer, and Claude can then read the files there, organize them, and create new ones. After granting access to Downloads, for instance, you could ask "Organize my Downloads folder by file type and date" and see the sorted result in the folder itself.

The second route is computer use, in which Claude works your apps directly by clicking, typing, and navigating the screen. It's available on Pro, Max, and Ultra plans. Team and Enterprise organizations get it as a beta that reaches only some organizations, and an Owner must turn it on before it works.

Both routes are open to Claude only while Claude Desktop is running.

## What the safeguard covers

| Case | Does the default ask-first protection apply? |
|---|---|
| Permanently deleting files in a folder you connected | Yes |
| Actions taken through computer use | No |
| Files a task keeps for itself in the cloud | No |
| Files a task keeps for itself on your computer | No |

By default, then, Claude asks before it permanently removes a file from a connected folder. A deletion made through computer use falls outside that protection, so don't count on the same prompt when Claude is clicking and typing in an app.